**The `key` action**

`key` is an action of the `computer` toolset in the Claude Messages API that presses a key or key combination on the keyboard. Its call is a `ComputerKeyToolUseBlock` carrying a `ComputerKeyInput`. Modifiers are combined with a key by writing "+" between them, as in "ctrl+s", "alt+Tab" or "ctrl+shift+Escape". The combination goes in the input's `text` field:

```json
{ "text": "ctrl+s" }
```